**Must I log out of gcloud to test a different identity?**

*I want one Python script to call Claude Models on Google Cloud (Anthropic managed) as a test identity. I figure my everyday gcloud login will take over unless I remove it.*

Your login can stay. It feeds Application Default Credentials (ADC), Google's standard credential lookup, and ADC sits at the bottom of the SDK client's order. The client stops at the first of these that it finds:

1. A token provider passed when you create the client, `token_provider` in Python.
2. A Google credentials object passed when you create the client, `credentials` in Python. The Go SDK doesn't offer this option.
3. ADC.

Hand the test identity to `AnthropicGoogleCloud` through either of the first two options, and it takes priority over ADC.